`type: "agent"`, `id` and `version` are the three keys of the object that pins a Claude Managed Agents (beta) session to one agent version. A session is an instance of an agent inside an environment. When its `agent` field holds this object, for example `{"type": "agent", "id": agent.id, "version": 1}` in Python, exactly that version runs. This control lets a developer stage the rollout of new agent versions independently.